To let a Claude Agent SDK agent edit files without stopping for approval on each edit, set its permission mode accordingly. A checkpointing setup can pair this with file tracking: the edits go through unprompted, and the app keeps the ability to rewind them. The mode that auto-accepts file edits is `acceptEdits`, shown here in TypeScript next to the checkpointing options (Python writes `permission_mode="acceptEdits"`):

```typescript
const opts = {
  enableFileCheckpointing: true,
  permissionMode: "acceptEdits" as const,
  extraArgs: { "replay-user-messages": null }
};
```